# How to write a lesson phase for a Word document

These steps apply when the `k12-lesson-plan-creation` skill (anthropics/k12-teacher-skills) takes its Word path, rendering the blocks in `lesson.json` into Word documents.

1. **Open the phase with a `phase_header`.** It renders as an h2 heading with minutes.

   ```json
   {"type": "phase_header", "name": "Warm-up", "minutes": 10}
   ```

   Check that the `minutes` of all phase headers add up to `shared.duration`, the lesson length stored in the `shared` registry.

2. **Use real headings.** Other sub-sections inside a section take `h2`, and a title above one block (a table, a list group, the look-fors) takes `h3`. A bold paragraph is not a section title.

3. **Keep prose short.** Three sentences is the limit for a `paragraph` or `labeled` block. Split, bullet or table anything beyond that.

4. **Ration callouts.** A `callout` flags the few moments that a teacher must not miss, so the phase should read as plain script with one or two at most. Put teacher asides, such as watch-fors and confer prompts, in `labeled` or `instructions` blocks.

5. **Do not quote the standard again.** Its verbatim text appears once, in the target-standard callout assembled from `shared`.

6. **Gather variants in one `table`.** Per-group supports, per-phase differentiation and tiered look-fors use rows for phases or features and columns for variants, at about 25 words or fewer per cell.

7. **Leave the phase uncolored.** Per-phase and per-section colors are not set, because the documents use minimal color to print cleanly in black-and-white. Styling comes from the `theme` fields `primary`, `title_size` and `body_size`, which apply to every document.